A self-hosted Claude Managed Agents server that won't start after an upgrade from any release may have a noncompliant database connection string. Token logins, and every other login that isn't a SCRAM password, require removing `channel_binding=require`. An `ssl` parameter has to give way to `sslmode`. A colon inside the username is not allowed. With multiple hosts, supply one port in total or one per host. Finally, a host must be specified somewhere: the string itself, its PostgreSQL service file, or `PGHOST`.